Ahmed, new to an infrastructure team, is tracing how Anthropic can tell which Claude Code session a request belongs to. The requests leave through a gateway in the team's network, and he can't see what identifies the sender once they pass it.

The team uses the self-hosted Agent Proxy, which sends Anthropic a check, a description of a request, before forwarding that request. Each check carries the session's credential. The session presents it to the proxy as `Proxy-Authorization`, and the proxy removes that header and sends the credential in a separate field of the check.

One case differs. When the session's credential works only through the proxy, the check carries the Anthropic token that the proxy keeps for it instead. An Anthropic token is a runner or session token that the Anthropic API accepts directly.